**`invalid_grant` on a retried code exchange**

`invalid_grant` is what `auth.claude.com` returns when a back end retries a timed-out code exchange whose first attempt got through. This applies to Linked billing, the beta feature that bills Claude API requests to a customer's organization. The next step is to check whether the customer is linked, which the Claude Console shows under **Linked customers** on the app's **Overview** tab. If the customer isn't linked, start again from the pushed authorization request, which comes before the customer's approval.